Greta's team finished moving a consultancy's laptops from Claude Desktop on a cloud provider to Claude Enterprise last month. While cleaning up device policies, she is about to remove the migration setting. Then she hears that Anthropic may soon enable copying of Claude's remembered notes for her organization, and she wonders whether the laptops have missed their chance.

They haven't, if she leaves the key in place. Anthropic turns on memory migration per organization. If it does so after a computer has already migrated, Claude still copies the memory from Claude (third-party), the app on the cloud provider, on that computer, as long as `importThirdPartyHistoryIntoOrgUUID` is still deployed. The copy runs only where that key is present, and users aren't asked first. Her Anthropic account team can confirm whether memory migration is on.